**When the proxy keys are read**

`egressProxyUrl` and `egressProxyPacUrl`, the two managed keys that pin a proxy address or a PAC (proxy auto-configuration) script for Claude Desktop on 3P, are read once, at launch. After you add either key to the configuration that you deploy with MDM, quit and reopen Claude Desktop so that it takes effect. Then confirm which proxy is in use. The keys work in Claude Desktop 1.44121.1 or later.